**We recorded an attestation on a user profile, but the Claude API returns `"policy_attestations": {}`. Did it get lost?**

An empty map does not show that. Reading policy attestations on a beta user profile requires the `platform-efs-attestation-2026-11-05` beta header, and without it the field can be `{}` whatever the profile holds. Add this to the request:

```bash
-H 'anthropic-beta: platform-efs-attestation-2026-11-05'
```

The map is keyed by attestation key, for example `efs_edc_20261119`, and each value says how your platform established the attestation. Type `list` means the platform found the end customer in a version of the key's eligibility list, identified by `eligibility_list_id`. Type `policy` means the platform itself applied the definition in the key's policy. Type `unspecified` means the attestation was recorded without saying how it was established.